Constants in a Python MCP server belong at module level with UPPER_CASE names, and type hints should appear across the whole codebase. The file also needs the right imports, including those from Pydantic, the library used for input validation. All three conventions are items that the mcp-builder skill in the anthropics/skills repository places under Code Quality in its Python MCP Server Implementation Guide checklist.

```python
from pydantic import BaseModel, Field, ConfigDict
```